Separating current obligations from non-current ones on a balance sheet means splitting three items in two. The current portions of deferred revenue, long-term debt and operating lease liabilities join accounts payable, accrued liabilities and other current liabilities in the current group. Long-term debt, non-current deferred revenue, non-current operating lease liabilities and other non-current liabilities make up the remaining group. Anthropic's knowledge-work-plugins GitHub repository shows this arrangement in the balance sheet reference format of the finance plugin's `financial-statements` skill.